**Agent Skill names: gerunds mandatory?**

No. Gerund form (verb + -ing, as in `processing-pdfs`) is the suggested style for naming Agent Skills that Claude uses, but two other patterns are acceptable:

- **Noun phrases**, such as `spreadsheet-analysis` or `pdf-processing`
- **Action-oriented names**, such as `analyze-spreadsheets` or `process-pdfs`

A spreadsheet Skill could therefore be called `analyzing-spreadsheets`, `spreadsheet-analysis` or `analyze-spreadsheets`. Whichever style you choose, use it across your whole collection, because mixing patterns is something to avoid. Every style must also stick to lowercase letters, numbers and hyphens in the `name` field.